A bookshop's web developer, Gwen, wants her chatbot to display how many titles a search returned. Her workaround counts lines in the text that the tool produced.

A Model Context Protocol (MCP) tool result can carry a `structuredContent` field, which is data that the application can use directly. The TypeScript client in the MCP tutorial "Build an MCP client" (docs version 2026-07-28) uses it for this purpose. After `callTool` returns a `result`, the client checks whether the field is an array and, if so, reports its length in the output shown to the user:

```typescript
if (Array.isArray(result.structuredContent)) {
  finalText.push(
    `[${toolUse.name} returned ${result.structuredContent.length} items]`,
  );
}
```

The `Array.isArray` test means that the line is skipped when the field is missing or holds something other than an array. The result still goes to Claude as a `tool_result` block afterwards.